**Q: The MCP tunnel token rotation endpoint we call is flagged deprecated. Is our production job already broken?**

It isn't. An existing integration that calls the Admin API endpoint `POST /v1/organizations/tunnels/{tunnel_id}/rotate_token` keeps working during the migration window. Continue sending the header `anthropic-beta: mcp-tunnels-2026-05-19`, and keep using credentials with the `org:manage_tunnels` scope.

That support has a limit: after the migration window, the endpoint will be removed and your job will need another route. The successor is `/v1/tunnels` on the Claude API, which uses the `anthropic-beta: mcp-tunnels-2026-06-22` header and a WIF token with the `workspace:manage_tunnels` scope. Both the header and the scope change when you migrate.